Repeated deviations from the same clause position can suggest that a contract playbook is out of step with practice. In Claude's Commercial Legal plugin, an agent keeps watch on the deviation log for that pattern, and once a position has been deviated from enough times it proposes a playbook update. The agent, described in the listing as data-triggered, is playbook-monitor.